# Claude Tag controls that do less than their names suggest: questions and answers

Claude Tag lets Claude work in Slack channels. These four questions cover limits on its admin settings.

**Does Full access give Claude its usual reach in a channel with guests?**
Not entirely. Setting **How should Claude work in channels with guests** to **Full access** applies the scope's bundles, connectors, instructions, repositories, memory and skills. Even so, Claude won't search the workspace, look up people or channels, or read any channel besides the current one while a Slack guest is included. Results could expose content that guests can't see in Slack, which is also why Claude doesn't search private channels. Make such requests from a channel without guests.

**Does Channel only hide Claude's replies from guests?**
No. It narrows Claude's access while a guest is present. Guests can read Claude's posts under every value.

**Does an auto-join pattern enable Claude in matching channels?**
No. While the **Enable Claude Tag** switch covering a new channel is off, whether it comes from the workspace or the **Slack** page, Claude doesn't join.

**Is a blocked pattern enough on Enterprise Grid?**
With the app installed for the whole Slack organization, a blocked pattern is dependable in a single-workspace channel only under three conditions together: it's on the **Slack** page, the Grid is paired with the `enterprise_` code, and no workspace in the Grid is paired to another Claude organization. If you can't confirm all three, also turn off **Enable Claude Tag in this channel** on the channel page's **General** tab and run `/remove @Claude` there. The switch is unavailable when the **Slack** page shows **Respond in channels**, and members can add Claude back.